A hobbyist who built his own Linux desktop asks Claude to run a script that renames his music files. The app tells him that virtualization isn't available, and he starts to suspect that his hardware is unsuitable.

A firmware setting may be the cause. For Claude to run commands on the computer, Claude Cowork in Claude Desktop on Linux (beta) uses hardware virtualization, known as KVM. Most computers support it, but it is sometimes turned off in firmware. When Cowork says virtualization isn't available, the fix has two steps:

1. Enable virtualization in the BIOS or UEFI settings.
2. Restart the computer.

Local commands also require membership in the KVM group, plus QEMU and its supporting packages. With unified Claude, tasks run in the cloud, so virtualization matters only for running commands locally. Cowork is included in the paid plans: Pro, Max, Ultra, Team and Enterprise.